**Writing the signed-out screen for a Sign in with Claude app**

A product writer was asked for the text that appears after a token refresh fails with `invalid_grant` in an app that uses Sign in with Claude (beta; behavior can change). The app keeps tokens separately on each of a user's devices. Three drafts show how the platform's rules shape the wording.

**Draft 1: "You unlinked this app from your Claude account."** This claims more than the app knows. The user may have unlinked it on claude.ai, but clicking **Log out of all devices** there can lead to the same error.

**Draft 2: "Your session expired. Signing you back in now."** The first sentence guesses again. An expired refresh token does get `invalid_grant`, but so does one that has been replaced, and either claude.ai action may be the cause instead. The second sentence describes a real pitfall. Recovery means a new sign-in with offline access, the approval that lets the app keep its access, and that sign-in ends the user's tokens on their other devices. An app with per-device tokens should not launch it automatically.

**Draft 3: "You're signed out. Sign in with Claude to continue. Signing in here will sign you out of this app on your other devices."** A sign-in button sits below the text, and nothing happens until the user presses it.

The third draft was adopted. It names no cause, so it is accurate for an unlink, a log-out of all devices, an expired token or a replaced one. It matches the handling that `invalid_grant` calls for: treat the user as signed out, direct them to a sign-in that requests offline access, and let them begin it when tokens live on each device.